**I set `allowedHttpHookUrls` to an empty list in our Claude Code managed settings, so nobody's HTTP hooks can send anything out. Right?**

No. Claude Code merges `allowedHttpHookUrls` entries across settings files, so a developer can add entries to a managed list that you left empty. The setting that decides which hooks run is `allowManagedHooksOnly`.

Those two keys, `allowManagedHooksOnly` and `allowedHttpHookUrls`, are the managed controls for hooks as an egress path, meaning a route by which session content can leave a machine. An empty URL list alone doesn't close that route.

To watch hook activity, collect three OpenTelemetry events from Claude Code: `hook_registered`, `hook_execution_start` and `hook_execution_complete`.